**Disable and Uninstall for the Claude Code VS Code extension**

**Disable** and **Uninstall** are the two actions for turning off or removing the Claude Code extension in VS Code. Both are reached by opening VS Code's Extensions view and selecting **Claude Code**. **Disable** turns the extension off and keeps it installed. **Uninstall** removes the extension. After an uninstall, you can also remove the data that the extension leaves and keep the Claude Code CLI from reinstalling it.